SEP-3392 (Final, created 2026-09-25) uses directories to show the maturity stage of a Model Context Protocol (MCP) extension. Inside an `ext-<area>` repository, the extension's specification sits in one of these locations:

```
specification/experimental/
specification/beta/
specification/stable/
```

Because the directory carries the stage, a single repository can contain extensions at different stages, and a stage change never causes a repository to be renamed. This describes the design as accepted; the current MCP specification is authoritative for later changes.